A screenwriting-feedback service on Claude Haiku 5.5 adds one scene after another to a single conversation, and the late turns cost far more than the early ones. Claude Haiku 5.5 bills prompts over 100,000 tokens at its long context prices, and a long session drifts past that line.

Compaction at a token threshold on the Messages API summarizes the conversation once the prompt reaches a trigger. The default trigger, 150,000 tokens, sits above the price line, so the developer should set one well under 100,000. Anthropic tried 90,000 on October 21, 2026, with 10,000 tokens of filler per user turn, no tools and the 5-minute cache. The largest prompt held 97,269 tokens, and a 45-request session cost $0.082 USD at list prices, down from $0.272 USD at the default.